A string such as `claude_gen_file_abc123` tells the Claude API's Compliance API which assistant-created file to download. That id goes directly into the URL, between `generated-files/` and `/content`, in a request to `GET /v1/compliance/apps/chats/generated-files/{claude_gen_file_id}/content`. The download endpoint has no other path parameter, and the one that carries the id is named `claude_gen_file_id`.